Deleting an old search result from the message list by hand looks harmless, but a client-side edit to an earlier turn can invalidate thinking blocks in all the assistant turns that follow it. On Claude models with preserved thinking, there is a way to avoid this risk: let the API do the clearing. Context management performed on the server never invalidates thinking blocks on those models. The Claude API offers such server-side clearing through context editing, a beta enabled by the `context-management-2025-06-27` header.